`WithRawResponse` is a prefix for any HTTP method call on a client or service in the Anthropic C# SDK. It gives access to the response headers, the status code and the raw response body. Read `StatusCode` and `Headers` on the returned object, or use its `RawMessage` property for the raw `HttpResponseMessage`. Below, `client` is an `AnthropicClient` and `parameters` is a `MessageCreateParams`.

```csharp
var response = await client.WithRawResponse.Messages.Create(parameters);
var statusCode = response.StatusCode;
var headers = response.Headers;
```